**The message list keeps growing after a slow import**

A bookkeeping assistant held on to its whole history because a bank-feed import, an async tool call, was running when the conversation was summarized. The import ended long ago, and the developer wants to stop shipping hundreds of old messages.

Under threshold compaction on the Claude API (beta, `compact-2026-01-12`), the end of the call is not the signal to trim. The signal is a later `compaction` block, the block that carries the API's summary, meeting two conditions: it has a summary, and no call was running at it, meaning no call's latest `tool_result` before it had `status: "running"`. At such a block, every message before it can be dropped.

One side effect needs attention. If the dropped messages include a `tool_addition` or `tool_removal` block, dropping them undoes that change to the tools.